Routing every Claude Code session through a proxy doesn't seal the runner that hosts those sessions. A session may still query DNS, contact the cloud metadata server, reach its Kubernetes node, read the secret, environment, and files of its runner, or call the Anthropic API directly where the egress rule on outbound traffic permits that. These are the paths that a session keeps around the self-hosted Agent Proxy, which is in public beta. Each one needs its own plan from whoever deploys the proxy to production.